An agent in Claude Managed Agents needs to know what is inside a memory store, the public beta cross-session document collection. A developer tells it through text supplied on the store itself, such as "Per-user preferences and project context." That text is handed to the agent, so its audience is the model, not a human colleague. The field that carries it is `description`, passed in Python to `client.beta.memory_stores.create`.